**Measured something other than 40 pixels?**

When the height differs from 40 pixels, the font sizes are worth checking. The figures of 40 pixels tall, a 20 by 20 pixel logo, a 10-pixel gap before the words, 8-pixel corners, 12 pixels of side padding and 8 pixels of vertical padding describe one case. That case is 14-pixel button text (`font-size: 0.875rem`) on a page with a 16-pixel root font size. They are the default sizes of the Claude button for Claude Platform OAuth, a beta service, and they scale with the button's font size.